**New to this. I installed Claude for Intune on a test iPhone but haven't logged in yet. Is it already under Intune's control?**

Not yet. Installing the app isn't enough to make it "managed." Claude for Intune, the version of Claude for iOS built for organizations that use Microsoft Intune, reaches that state only once the user signs in with organization credentials after installation, and a restart may be required. Sign-in is through Microsoft only, using "Continue with Microsoft." Before you try it, make sure an Intune app-protection policy that includes Claude for Intune is assigned to a user group containing your test user, since the app signs people out when no policy applies to them.